A podcast studio's app has an agent send long transcription jobs to an MCP server that reports percent complete. The developer hopes that the agent can narrate progress, and assumes that runtime pauses while the job runs.

Neither holds for an MCP Task, a call that an MCP server runs beyond the usual MCP tool time limit in a Claude Managed Agents session with async tools (beta, header `managed-agents-2026-04-01`).

The agent can't see the progress of a running MCP Task, even if the MCP server reports it. The thread stays `running` for as long as the task runs, so runtime accrues.

Event handling needs no new code. An MCP Task has the same events as any other MCP tool call, and its `agent.mcp_tool_result` event comes when the call ends. The app can mark a transcription call finished on that event.